**Why is there no Workspace geo field in my Claude Console? We use Claude on Google Cloud, the Anthropic-managed version, and I wanted a US default for the whole workspace.**

The missing field is expected. On Claude Models on Google Cloud (Anthropic managed), workspace geo, the setting for where data rests and where endpoint processing occurs, can't be configured. Every workspace uses `"us"`, and the Console omits the field.

The workspace's inference geo settings, which elsewhere let you set a default and restrict the allowed geographies for inference, aren't configurable on this platform either. To request US-only inference, set the parameter on each Messages API request to a supported model:

```json
"inference_geo": "us"
```